**New Claude Code commands in VS Code (2.1.331)**

Four entries joined VS Code in Claude Code 2.1.331, released November 23, 2026:

- **Add Cell to Chat**, in the notebook cell menu, attaches a cell with its outputs or error.
- **Fix with Claude Code** puts the problem into the chat box. It is a quick fix for errors and warnings and also appears on failed tests in the test peek and the Test Results view.
- **Add to Chat** is in the right-click menu of changed files in the Source Control view.
- **Resolve Merge Conflicts** is in the editor title of a file with merge conflicts and in Source Control's Merge Changes group.